A few hiking trails are still missing descriptions after an outdoor guide app's bulk Claude run. The script handled successes and errors, yet these trails landed in neither pile, and the developer spent an afternoon hunting for a flaw in their prompts.

Claude's Message Batches API, the asynchronous half-price route for Messages API requests, has four outcome types: `"succeeded"`, `"errored"`, `"canceled"` and `"expired"`. Code that branches on only the first two overlooks the rest. When `result.result.type` is `"expired"`, the right response is to resubmit that request. In the Python SDK, assuming `originals` is the app's own dictionary from `custom_id` to the `Request` it sent:

```python
again = [
    originals[r.custom_id]
    for r in client.messages.batches.results(message_batch.id)
    if r.result.type == "expired"
]
if again:
    new_batch = client.messages.batches.create(requests=again)
```